**Detecting that Claude is asking for a tool call**

Code that exposes functions to Claude through the Claude API needs to know when to run one, which one to run, and with what arguments. The last two answers come from a content block in the response that holds the tool's name and the requested input; its type is `tool_use`. The cue that it is time to run the tool is the response's stop reason, which is set to `stop_reason: "tool_use"`. This TypeScript prints the requested calls:

```typescript
for (const block of response.content) {
  if (block.type === "tool_use") console.log(block.name, block.input);
}
```